An office manager asked Claude to help reorder supplies on a vendor's website and noticed grey boxes over the login and card fields in the screenshots. She wondered whether the page had failed to load.

The page was fine. Her company ran Claude Desktop as a third-party deployment, and Claude Desktop v6.28899.2 (2026-11-19) changed the built-in browser in Cowork (`builtinBrowserEnabled`) to hide recognized password, one-time code, card and Social Security number fields from Claude. Screenshots showed grey boxes in their place, and page text left them out.

The hiding has limits. It can miss fields, and screenshots still show numbers that a page prints. If the vendor's confirmation page printed a card number as ordinary text, that number would still be visible in a screenshot.